Datadog watches the storefront at an outdoor-gear retailer, while its recently acquired rentals arm uses Dynatrace. A gear-recommendation bot on the Messages API shows up in neither, so latency spikes go unexplained.

Both tools are partner platforms for Claude's OpenTelemetry traces. Datadog offers AI-powered observability and security. Dynatrace offers observability built for the age of AI. Claude's traces can go to either over the OpenTelemetry Protocol (OTLP), so the team can view them in a platform it already has and track latency and token spend there.

Installing the Anthropic SDK and registering a tracer provider turns on SDK tracing without any permission. Alternatively, an Admin adds a destination in the Claude Console or with the Admin API. That route, API tracing, is available on the Claude API, Claude Platform on AWS and Claude Models on Google Cloud (Anthropic managed).